The volunteer coordinator at a community food bank can explain in detail how shift sign-ups should work, but she has never designed a database, written server code or laid out a screen. She wants to know how much of that she would have to supply herself.

According to the Base44 connector listing in the claude.com marketplace, her contribution is the description. A user describes what they want to build, and Base44 generates a full-stack project, meaning one that covers the data, the logic behind the scenes and the visible interface. The listing names three parts of that project: data models, backend logic and a working UI (user interface). With the connector added to Claude, she would write out the sign-up app she has in mind in the conversation, and Base44 is the party that generates the project from it.